An engineer is building an agent that tidies a web-based file manager. It must open context menus, extend selections while holding Shift, and open folders with two clicks. He expects to design a custom tool for each gesture.

Claude Platform's browser use tool (`browser_toolset_20260801`) already defines five click members: `left_click`, `right_click`, `middle_click`, `double_click`, and `triple_click`. All five share one input shape, so his executor, which carries out the calls in his own browser, can parse them the same way:

- `target` is a `Target`, meaning either a coordinate or a referenced element.
- `modifiers` is optional and names a chord held during the click, such as `"shift"` or `"ctrl+shift"`.
- `tab_id` is optional and defaults to the active tab.

A Shift-click is therefore `left_click` with `modifiers` set to `"shift"`. When the agent needs to select existing text, `triple_click` typically selects a line or paragraph.